Shadcn UI is a plugin listed in the Claude marketplace on claude.com, at the address https://claude.com/marketplace/plugins/shadcn-ui. Its listing describes it as a Model Context Protocol (MCP) server for shadcn/ui components. The plugin's name is written Shadcn UI, while the components that it serves are written shadcn/ui, in lower case with a slash. The listing page includes an "Add to Claude" link.